`client.beta.organization.analytics.usage` and `client.beta.organization.analytics.cost` are the Anthropic SDK accessors for the Usage and Cost Analytics API, which serves Claude Console and Claude Enterprise organizations alike. A second route to organization usage and cost data is the Admin API's older pair of reports. They are legacy but still supported, absent from the SDKs, and called with raw HTTP at `https://api.anthropic.com`:

```
GET /v1/organizations/usage_report/messages
GET /v1/organizations/cost_report
```